Landing back in Claude with your test server's custom connector connected is the final result to look for. On the way there, Claude's approval page should come first, any sign-up steps of yours second, and your permission screen, where you allow access, third. Your terms and privacy policy must have been shown ahead of account creation. When all of that holds, your test of signing up with Claude from a connector (beta) has passed, and you remove the custom connector.